# Haphazard and Systematic Sampling Compared

Anthropic's finance plugin, in the knowledge-work-plugins repository, includes an audit-support skill for SOX 404 work, in which management assesses its internal controls over financial reporting. A control is tested on a sample drawn from the population, meaning all the transactions subject to that control during the period. Two of the skill's selection methods, haphazard and systematic, suit opposite kinds of population.

| | Haphazard | Systematic |
|---|---|---|
| When to use | Random selection is impractical (no sequential population listing) and the population is relatively homogeneous | The population is sequential and even coverage across the period is wanted |
| Advantages | Simple, no technology required | Even coverage, simple to execute |
| Disadvantages | Not statistically valid, susceptible to unconscious bias | Periodic patterns in the population could bias results |

With haphazard selection, the tester chooses items without any specific pattern and makes sure that the choices are spread over the full population period. The skill warns against unconscious habits, such as always taking items from the top or favoring round numbers.

Systematic selection relies on arithmetic instead. The tester divides the population size by the sample size to get the sampling interval, picks a random starting point inside the first interval, and then takes every Nth item. In the skill's illustration, 1,000 items and a sample of 25 produce an interval of 40, and a random start at item 17 yields items 17, 57, 97, 137 and onward.

Both methods carry a risk of bias, from different places: the tester's own habits in the haphazard case, and repeating patterns in the data in the systematic case. The skill does not provide audit or legal advice, and it says that qualified financial professionals should review all testing workpapers.